Slack Connect channels, which are shared with another organization, are a special case under Claude Tag read-only mode. Adding Claude in Slack ordinarily doesn't set up a channel where Claude is off, but it can set up a Slack Connect channel there if Claude can't confirm that a full member of your organization did the adding. The channel's stored guest policy is then `restrict`. The Claude Tag API is a beta for Claude Enterprise organizations only.